# Design note: side effects of putting Claude Code in npm's `allow-scripts`

npm 12 doesn't run Claude Code's postinstall step by default, which leaves `claude` without its native binary. For a global install, one remedy is to list `@anthropic-ai/claude-code` in `allow-scripts` in the user npm config. The setting has effects outside that one install.

**Scope.** After the package is listed, npm runs Claude Code's install scripts on each subsequent install and update. Project installs are covered too, provided their `package.json` sets no `allowScripts`.

**Where `EALLOWSCRIPTS` can appear.** Once the setting is saved, the exposure depends on the npm version:

| npm version | Installs that can fail | Response |
| :- | :- | :- |
| 12.0.x | Project installs started by an `npx` tool or an `npm run` script | Update to 12.1 or later before saving the setting, for example with `npm install -g npm@latest` |
| 12.1 and later | `npm install` calls in `package.json` scripts run with pnpm 9, pnpm 10, Yarn 1 or another tool that passes them the setting | Use Claude Code's native installer instead |

**Local installs.** A local install in `~/.claude/local` should also go to the native installer and not use this setting.

**Rollback.** There are two ways to undo the change. Setting the list again without `@anthropic-ai/claude-code` keeps whichever other packages you include. Deleting the setting removes the whole list:

```bash
npm config delete allow-scripts --location=user
```

Either way, a machine still on npm 12 prints `Error: claude native binary not installed.` again after the next update. A team that rolls back because of `EALLOWSCRIPTS` failures can move those machines to the native installer, whose updates don't use npm.